A robotics team lets an agent query its Linear issues through a custom tool. Its TypeScript event loop currently fires the request whenever it sees any tool call, with no look at which tool was named or whether the call was permitted.

For a host-side custom tool in Claude Managed Agents, the orchestrator (the process reading the session's event stream) checks three things before it uses the host's key: the event type, the tool name and the evaluated permission.

```ts
for await (const event of stream) {
  if (event.type === 'agent.custom_tool_use' && event.name === 'linear_graphql' && event.evaluated_permission === 'allow') {
    const result = await linear.request(event.input.query, event.input.vars) // host's key
    // reply with user.custom_tool_result
  }
}
```

The agent's arguments arrive in `event.input`, and `linear` is the team's own authenticated client. This branch covers `allow` only. Calls evaluated as `ask` or `deny` are handled separately and do not run through it.